OpenSSH 8.5 is the minimum version for a non-Microsoft client named to make Claude Desktop's SSH remote session connections on Windows, and the minimum applies to a per-user client under `AppData\Local` too. The client must also accept the options that Claude Desktop passes, which a current Git for Windows does. Running the client with `-V` in a Command Prompt window shows its version:

```
"C:\Program Files\Git\usr\bin\ssh.exe" -V
```